To run one Claude Managed Agents session (beta) with no system prompt or no skills, clear the field explicitly, since leaving it out keeps the referenced agent version's value. Clearing means sending `null`, or an empty array where the field is a list. The `system` and `skills` fields can be cleared without exception; the other three overridable fields carry restrictions. These inherit-or-clear rules govern the `agent_with_overrides` form of the `agent` parameter at session creation.